**Q: First week with Claude here. I'd like a small script that makes it write an error response for a bad email address, as proper JSON. What would that look like?**

With structured outputs in the Anthropic Python SDK, you define the response body as Pydantic classes, pass the top-level class as `output_format` to `client.messages.parse`, and print `parsed_output`:

```python
from pydantic import BaseModel

client = Anthropic()


class Payload(BaseModel):
    message: str


class APIError(BaseModel):
    code: str
    detail: str


class Metadata(BaseModel):
    request_id: str


class APIResponse(BaseModel):
    status: str
    data: Payload
    errors: list[APIError] | None = None
    metadata: Metadata


response = client.messages.parse(
    model="claude-opus-5-6",
    max_tokens=1024,
    output_format=APIResponse,
    messages=[
        {
            "role": "user",
            "content": "Write an API response: request req_2abc3def has an invalid email.",
        }
    ],
)

print(response.parsed_output)
```

The user message tells `claude-opus-5-6` what happened, and `APIResponse` fixes the fields of the answer.